A vineyard's harvest-logging agent records sugar readings as files while it works. Unsure whether those edits survive or leave a trace, the developer begins writing a script that would re-upload everything through the API after each run.

The script is unnecessary when the files are written under `/mnt/memory/<store-name>/`, the directory where Claude Managed Agents mounts an attached memory store (public beta). Whatever the agent writes there is persisted back to the store. Each write also produces a memory version, an immutable `memver_...` snapshot, just as a host-side `memories.update` call would. The agent's edits and the developer's own corrections therefore land in the same audit trail.

Timing differs on self-hosted sandboxes. There the agent writes to a local copy that the worker reconciles with the store on an interval, so another session sees a new reading only after that sync has happened.